**Important events for an MCP server to log**

Server-side logging in the Model Context Protocol (MCP) should record what the server is doing as it runs, and this applies to every transport. Five kinds of events are important to log: startup steps, resource access, tool execution, error conditions and performance metrics. The destination varies, with stderr available for stdio servers and OpenTelemetry available for all transports, but the list of events stays the same.